Expertise built into a product, deep integration with the other tools and platforms users depend on, and proprietary system data and workflows together give a startup something that is difficult to copy. These three make up what Anthropic calls accumulated depth, the basis of a defensible moat, meaning a competitive position that holds up against imitation. Building that moat is the goal Anthropic's Founder's Playbook sets for an AI-native startup once it reaches the Scale stage.